**It answered, yet it claims to have no transcript**

Site reliability engineer Farah clearly remembers her background Claude Code session finishing a response. Even so, attaching to it produces `This session has no saved transcript`. Her install is older than v2.1.214.

That refusal normally means a session moved to the background stopped before running a turn of its own. Before Claude Code v2.1.214 there was another possible cause: an unreadable folder in `~/.claude/projects` could make the transcript scan miss the saved conversation, so the refusal appeared even for a session that had finished a response.

The fix is to update Claude Code to v2.1.214 or later, which tolerates unreadable folders during the scan. This fits Farah's case better than `claude respawn <id>`, the command that the message suggests, because respawning starts the session fresh.